"Writing an AI diligence statement" is a Claude Academy resource in the "Collaborating with AI" collection. It helps people create disclosures of AI use in their work that are transparent and specific. Diligence is also the name of one of the four Ds in the AI Fluency framework, alongside Delegation, Description, and Discernment.